Long-form content and batch generation are among the cases for which the Claude marketplace plugin Brand Voice offers a dedicated agent. That agent takes a specific content request, applies the brand guidelines to it, and produces sales and marketing content aligned with the brand. Its name within the plugin is content-generation.